Tenants of a property management company ask a Claude API chatbot about their building. The building handbook is in the prompt, yet a question on recycling pickup gets an answer describing common practice elsewhere instead of this building's schedule.

External knowledge restriction targets this blend. It is an advanced technique for reducing hallucinations: the prompt explicitly instructs Claude to use only the information in the provided documents and not its general knowledge.

```text
<documents>
{{DOCUMENTS}}
</documents>

Answer the tenant's question using only information from these documents. Do not use your general knowledge. If the documents don't cover it, say "I don't know."
```

The final line adds a second technique, permission to admit uncertainty, which gives Claude something to say when the handbook is silent. Neither instruction eliminates hallucinations entirely, so critical information still needs validation.